**I assumed the script behind a dynamic workflow gets its own sandbox on self-hosted Claude Managed Agents. Correct?**

No. With dynamic workflows (beta), the script that an agent writes to start many agents runs inside your server's process, and it is the only agent-written code that does. Its isolation comes from an interpreter, which keeps the script away from:

- files and the network
- other programs
- environment variables and credentials
- other sessions

There is no sandbox around that interpreter. The feature is on by default, so decide deliberately: keep it on if your organization accepts agent-written code running outside a sandbox, and turn dynamic workflows off if it doesn't.